Documents, query logs, catalogs, semantic layers, dbt and BI metadata are the inputs that one Claude marketplace plugin says it draws on to build up business context for answering analytical questions. In the words of its listing, "Business context strengthens continuously" as the product learns from them. The plugin making this claim is WisdomAI, which describes itself as the enterprise data harness inside Claude.